A logistics firm asks Rahul, who maintains a dispatch assistant, to connect its Claude Console organization a second time for another department. He creates a new profile for it, and the attempt is refused.

This is how linked billing (beta) works. The feature ties a customer's Console organization to a platform's app through a user profile, the record that the platform creates for each paying customer organization. Each app allows one profile per customer organization and one customer organization per profile. Because the firm's organization is already linked to Rahul's app through another profile, the new link is refused. The reverse holds too: a profile already linked to the app can't be linked to a second organization. If Rahul wants the firm on the new profile, he unlinks the existing link first and then links again.